Alphabetical order and equal word counts govern how Claude is to present CRM (customer relationship management) options when a business owner directly asks which one to get. That question counts as an explicit invitation, so Claude explains what every connector in the category unlocks. The final pick stays with the owner. These conditions are written into the gotchas file of smb-onboard, the onboarding skill in Anthropic's Small Business plugin.